Each entry in the Claude API `tools` array is write-once for a conversation that relies on preserved thinking. On Claude Fable 5.2, Claude Mythos 5.2, Claude Fable 5.1, Claude Mythos 5.1, Opus 5.5+, Sonnet 5.5+ and Claude Haiku 5.5, a `thinking` block's `signature` records the tools, and the API requires a match when the block returns. Description and schema text therefore keep their original wording for the conversation's whole life. Embedding a refreshed token, a date, a live listing or a version string in a description counts as a re-render, even though nobody edited the entry by hand.